# Two Layers of a Request to Claude Platform on AWS

It helps to picture a call to Claude Platform on AWS as an AWS layer wrapped around an Anthropic layer.

The outer layer belongs to AWS infrastructure and settles identity, permission and payment. Requests are authenticated with SigV4, the AWS method of signing a request with credentials. AWS IAM decides who may access the service. Charges arrive through AWS Marketplace.

The inner layer is the Claude Developer Platform, and Anthropic operates it. For that reason the API surface matches the first-party Claude API with same-day parity. The match has per-feature exceptions, so the availability of a particular feature on this platform is worth confirming before relying on it.

A small Python program shows where the layers meet. It needs `pip install -U "anthropic[aws]"`.

```python
from anthropic import AnthropicAWS

client = AnthropicAWS()
client.messages.create(
    model="claude-opus-5-6",
    max_tokens=1024,
    messages=[{"role": "user", "content": "Hello"}],
)
```

The constructor deals with the outer layer. Called without arguments, `AnthropicAWS()` takes the region from `AWS_REGION` and the workspace ID, which routes requests to your Claude workspace, from `ANTHROPIC_AWS_WORKSPACE_ID`. Both must be available, as there is no default for either.

The `messages.create` call belongs to the inner layer, and its arguments say nothing about signing, IAM or billing. It names the model `claude-opus-5-6` in bare first-party form, sets `max_tokens` to 1024 and sends one user message.